Ravi, who manages operations for a chain of gyms, has just created a design system in Claude so that decks will carry the gym's brand. He is looking at a blank page and wondering whether he has to type in every color himself.

He doesn't. A new design system opens empty, with the question "Not sure where to start?" and a card for each way to fill it in, including Sync from GitHub, Build from connectors and Upload brand files. Choosing a card starts Claude working in the conversation beside the page. Upload brand files has a different order: the person adds the files first and then chooses Create design system. Ravi has logos and a few finished slides, so he picks that card, adds them and selects Create design system. The feature is in beta on Pro, Max, Ultra, Team and Enterprise plans, not Free.